A newly hired head of contracts wants to know, before she starts, how long onboarding a legal assistant will take and what she should have ready. The opening script of the cold-start interview in the commercial-legal plugin (GitHub repository anthropics/claude-for-legal) tells her. It says the interview takes about ten minutes. Before reviewing anything, the assistant wants to learn how her team actually works: "not generic best practices, but *your* playbook, *your* escalation rules, *your* deal breakers." After a few questions it will ask her to point it at a handful of recently approved agreements, so that it sees the team's positions in practice and not just in theory. Gathering a few of those agreements ahead of time means she can share them when asked.